A developer advocate notices that his draft answers to repository issues keep growing into several paragraphs of background, often starting with an apology. He wants to know how long a reply should be. For Anthropic's claude-cookbooks repository on GitHub, the `review-issue` command (`.claude/commands/review-issue.md`) has Claude draft such replies, and two of its Response Tone Guidelines cover length and manner: "Link to resources rather than explaining everything inline" and "Don't over-explain or be overly apologetic".

In practice, a draft gives the direct answer and then points elsewhere for depth. For questions, the command tells Claude to link to relevant documentation at https://docs.claude.com, reference specific cookbook examples if applicable, and suggest the Discord at https://anthropic.com/discord for ongoing discussion. Its example bug reply links to GitHub's page on signing commits instead of describing the steps.